"Is my data used for training?" is a frequent question from nonprofits considering Claude. By default, the answer is no, because Anthropic does not train models on data from Team or Enterprise accounts. Since Claude for nonprofits is offered on exactly those two plans, the default covers it as well. The Trust Center and Privacy Center explain more.